**Q: I've set `thread` on my Claude API requests. Good to start the timing runs?**

One check comes first: confirm that the API accepted the field. A message thread lets calls after a conversation's first send only their new messages, so the evidence is in the size of the second request. Run a short conversation and look at that request's bytes. A request carrying only the new messages shows that `thread` was accepted, while one carrying the whole conversation again means you would not be timing a working thread.

Having the field in your code is not proof. An SDK helper may resend the conversation or drop the thread without raising an error, so rely on the bytes.